Teams that pass a file around usually repeat the same cycle: download it, share it, edit it, and send it back. Claude removes that cycle by letting people collaborate on a single doc inside Claude, with comments and edits visible to one another as they are made. The feature behind this is the shared artifact, and what a person can make and share varies by plan.